`PermissionResult` is the type that an `AskUserQuestion` handler returns in the Claude Agent SDK for TypeScript. `AskUserQuestion` is the tool Claude uses to ask the user clarifying questions. To deliver the user's replies, the handler sets `behavior` to `"allow"` and places two fields in `updatedInput`: the original `questions` array and the `answers` object, whose keys are question text.

```typescript
return {
  behavior: "allow",
  updatedInput: { questions: input.questions, answers }
};
```

The `questions` field is required for tool processing, so it must be passed back alongside `answers`.